On-demand compaction, under beta `compact-2026-09-04`, is the append-only form of background compaction and keep-tail compaction (summarizing old turns while retaining recent ones). The server turns the messages of an earlier request into a signed `compaction` block, so no history edit is needed and thinking in the kept turns stays valid. This form exists on the Claude API, Claude Platform on AWS, Google Cloud Vertex AI, Microsoft Foundry and Claude in Amazon Bedrock (`bedrock-mantle`). Model support differs by platform; treat it as unavailable for a model not listed on a given platform, such as Claude Fable 5.2, Claude Mythos 5.2 and Claude Mythos 5.1 on Amazon Bedrock.